**Q: The restart window passed and the laptop is idle, but Claude Desktop hasn't relaunched with our new bootstrap settings. What's holding it?**

In Claude Desktop 20.12914.0 or later, the automatic relaunch after a change from your bootstrap server (the endpoint that supplies per-user configuration) also waits up to six hours for:

- A command that runs in the foreground of a Terminal tab
- An upload
- Unsaved work in an artifact
- An import or export

On a Mac, it can wait up to six more hours for a locked keychain. Time in which the device sleeps doesn't count, and the changed settings wait as long as the relaunch does. To have the app wait for none of these, set the restart window to zero, which leaves users no time to finish:

```json
{ "relaunchEnforcementHours": 0 }
```